**My state shows `status.draining.removal_started = true` on an Anthropic External Storage resource. My understanding is that there's no going back from that. Correct?**

Correct. In the Anthropic Terraform provider's `anthropic_beta_external_storage` resource, the read-only boolean `status.draining.removal_started` becomes true once a delete has started removing the storage, and that removal can't be undone. From then on the storage can't be attached, and another delete finishes the removal.

This can happen even when a delete appeared to fail. The API refuses to delete storage that is in use, in which case Terraform shows the API's message and keeps the storage in its state. On `draining` storage, however, a refused delete can start the removal. Running another destroy then completes it.